Claude Haiku 5.5 is priced by prompt length on Claude Platform. When the prompt of a request is over 100,000 tokens, that request pays higher prices than a request at or under the threshold. Prompt length means every input token in the request. Tokens read from the prompt cache (cache reads) and tokens stored in it (cache writes) are part of the count, alongside the input that is not cached.